Before running a loop that tries one prompt at every Claude API effort level, a developer should check which levels the target model offers and remove the ones it does not have. A Python tuple such as `("low", "medium", "high", "xhigh", "max")` may therefore need trimming. Support for `xhigh` and `max` is limited to certain Claude models, which are named in Anthropic's Effort documentation.